SemVer exceptions in the Anthropic TypeScript SDK (`@anthropic-ai/sdk`) allow three kinds of backward-incompatible change to ship in a minor version:

1. Changes limited to static types, which leave runtime behavior unbroken.
2. Changes to library internals that are technically public but neither intended nor documented for external use.
3. Changes not expected to impact the vast majority of users in practice.

Apart from these, the package generally keeps to semantic versioning (SemVer) conventions, and backward compatibility is taken seriously so that upgrades go smoothly.